**I've heard Cowork described as a kind of third step, after chat and Claude Code. Is that really how Anthropic puts it, or did someone make that up?**

That is Anthropic's own framing. Its on-demand webinar "The Future of AI at Work: Introducing Cowork" lists "The Chat → Code → Cowork evolution" among its topics. In Anthropic's telling, each stage changed something different: Chat changed how people get answers, and Claude Code transformed how developers build software. Cowork then takes the execution power that Claude Code gave developers and, in Anthropic's words, "brings that same execution power to everyone." The webinar uses this three-stage progression to explain why Cowork exists and what problem it solves.